**The `contacts` path of a Zoom Contact Center campaign contact list**

In the Zoom Contact Center API, `/contact_center/outbound_campaign/contact_lists/{contactListId}/contacts` addresses the contacts on one campaign contact list. GET lists them, POST creates a contact, and PATCH updates a batch of contacts. Appending `/{contactId}` targets a single contact, and on that longer path GET gets it, PATCH updates it and DELETE removes it. The Zoom plugin's reference in anthropics/knowledge-work-plugins names the three collection operations as follows:

```
GET   /contact_center/outbound_campaign/contact_lists/{contactListId}/contacts   listCampaignContactListContacts
POST  /contact_center/outbound_campaign/contact_lists/{contactListId}/contacts   createCampaignContactListContact
PATCH /contact_center/outbound_campaign/contact_lists/{contactListId}/contacts   Updateabatchofcontactsonacampaigncontactlist
```